Among the common integration mixups listed in the Zoom plugin's REST API runbook (Anthropic's knowledge-work-plugins repository) is a rule about debugging order. It covers the case where authentication works but a Zoom API operation still fails. The runbook advises checking the token's scope and the ownership of the resource first, and turning to endpoint debugging only after those two have been examined.